**Why a usage row can begin earlier than the requested time**

Without a time bucket, the Claude API's token usage report covers whole hours, so the start time sent in the request is rounded down to the hour. With `time_bucket_width` set, every row instead begins where its own bucket begins. In both cases the start is inclusive, expressed in UTC as an RFC 3339 timestamp, and returned in the row's `starting_at` field. This describes `GET /v1/organizations/analytics/usage`, which is in beta and returns a 400 error for organizations with HIPAA readiness enabled.